Every setting in a ticket-resale marketplace's infrastructure lives in scripts, and the engineer who maintains them likes each feature to have an on and an off command. Her organization receives records whenever Anthropic staff view its Claude API content, and she searches for the call that would pause those records during load tests.

No such call exists. The records come from Access Transparency, which writes an `anthropic_access` activity to the Compliance API Activity Feed for each human view of covered content by an Anthropic employee. An organization can't turn Access Transparency off in the Claude Console or through the API, so her scripts need no disable step.

A friend at another company asks her how to get the same records. Access Transparency is available only to eligible customers, so he should check his contract terms or ask his Anthropic account representative.